**We're looking at Charlotte AI, and I've understood that its answers draw on our own environment's data. Have I got that right?**

Yes, according to the product's Claude Marketplace listing. It says of CrowdStrike Charlotte AI: "Every answer stays grounded in your own telemetry, detections, and security policies." Those three things, all belonging to the customer, are the stated basis for its answers. The listing also describes the reasoning side. Charlotte AI, CrowdStrike's agentic security analyst, is powered by Claude and is said to bring advanced reasoning to complex investigations, pairing autonomous intelligence with "the battle-tested judgment of an experienced responder." Both the grounding and the reasoning are claims that the listing makes about the product.